**Q: Can I smoke-test customer billing from Python for free, since the "customer" is just my second Claude organization?**

No. Under Linked billing (a Claude Platform OAuth beta), a test customer pays real money for billed requests, exactly as an actual customer would. The Python SDK call uses `client.beta.messages.create` with three additions: the beta name, the customer's user profile ID, and a billing policy. The client runs as your operator service account.

```python
client = anthropic.Anthropic()

message = client.beta.messages.create(
    model="claude-opus-5-6",
    max_tokens=1024,
    messages=[{"role": "user", "content": "Hello, Claude"}],
    betas=["user-profiles-billing-2026-10-01"],
    user_profile_id="uprof_01HV9Z",
    billing_policy={"type": "billing_policy", "bill_to": "user_profile"},
)

for block in message.content:
    if block.type == "text":
        print(block.text)
```

Replace `uprof_01HV9Z` with the profile that your test organization linked, and confirm it before running: another linked customer's ID would bill that customer with no error.